# Worked example: tracing sessions to a deployment and a memory store

Priya maintains an application on the Managed Agents beta of the Claude API and has two questions. Which sessions did one deployment create? Which sessions have a particular memory store among their resources? Both go to List Sessions, `GET /v1/sessions`, which returns a paginated list of sessions and takes optional filters in the query string.

For the first question she uses `deployment_id`, which keeps the sessions created by that deployment ID. She wants the whole history, and the endpoint excludes archived sessions by default, so she switches `include_archived` from its default of false to true.

```bash
curl -G https://api.anthropic.com/v1/sessions \
    --data-urlencode "deployment_id=$DEPLOYMENT_ID" \
    -d include_archived=true \
    -H 'anthropic-version: 2026-10-21' \
    -H 'anthropic-beta: managed-agents-2026-04-01' \
    -H "Authorization: Bearer $ANTHROPIC_API_KEY"
```

The second question calls for `memory_store_id`. It matches sessions whose resources contain a `memory_store` with the given memory store ID.

```bash
curl -G https://api.anthropic.com/v1/sessions \
    --data-urlencode "memory_store_id=$MEMORY_STORE_ID" \
    -H 'anthropic-version: 2026-10-21' \
    -H 'anthropic-beta: managed-agents-2026-04-01' \
    -H "Authorization: Bearer $ANTHROPIC_API_KEY"
```

This second call omits `include_archived`, so archived sessions do not appear in it.

To plan her report, Priya studies the session object in the endpoint's sample response. She picks `id` (a value beginning with `sesn_`), `title`, `status`, `deployment_id`, `resources`, `created_at` and `archived_at` as columns. The same object also shows `type: "session"`, `agent`, `environment_id`, `vault_ids`, `metadata`, `budget`, `async_tools`, `outcome_evaluations`, `stats`, `usage` and `updated_at`, which her report leaves out.